**When Anthropic has no component data for a plugin**

Anthropic doesn't have published component data for every Claude Code plugin. In that case, the **Will install** section that you see after running `/plugin` and selecting the plugin displays either what the plugin's marketplace entry declares or a short note. Which note you get depends on where the plugin lives. One fetched from outside the marketplace gets `Component summary not available for remote plugin`, while one kept within the marketplace gets `Components will be discovered at installation`.